Ines is a postdoc in combinatorics with a conjecture that has resisted her for weeks. She wants Claude to make one sustained attempt at it inside the Claude Code session she already has open, without a fleet of helpers running for hours.

The solo skill of the math-proof plugin, in Anthropic's anthropics/claude-plugins-official GitHub repository, fits that goal. With it, Claude works on one hard mathematics problem itself, in the current session. There are no sub-agents and no rounds. Claude reasons in stages and records each settled step in a notes file, so nothing already written is lost if a response is cut off. The run ends with a self-contained `proof.md`. Ines starts it with the problem stated in full, or with the path of a file holding it:

```
/math-proof:solo <problem statement, or the path of a file holding it>
```